For column profiling, a user might ask "Profile the columns in my events model and suggest dimensions"; for data loading, "Add an incremental model that ingests data from S3". A dashboard request could read "Build a canvas dashboard summarizing sales by region", and a metrics request "Create a metrics view for my orders table with revenue and customer count measures". These four are the sample prompts given for the Rill plugin, the Claude marketplace plugin for the Rill business intelligence platform.